Two jobs at a construction firm have output limits that were tuned with no reasoning in mind: a site-report writer capped at 8,000 tokens and a photo-caption sorter capped at 200. The developer needs new numbers for Claude Sonnet 5.6 (`claude-sonnet-5-6`).

On Claude Sonnet 5.6, thinking is always on, takes time and uses output tokens, so the Messages API's `max_tokens` must leave room for it. For code that ran without thinking, the amounts to add at `low` effort are about 16,000 for coding, agents and documents, about 1,024 for classifiers, and about 1,024 for chat and support.

The sorter is a classifier, so its limit becomes roughly 1,224. The report writer produces documents, so it lands near 24,000. That second figure has a consequence: when the limit is greater than 21,333, the SDK requires the code to stream the response.